A mobile puzzle studio keeps a side table in its database that maps each agent run to the build of level files that the run should balance. The C# backend writes a row, the container launcher reads it, and the two sometimes drift apart.

With Claude Managed Agents (beta) on self-hosted sandboxes, which are sandboxes running on the studio's own machines, the session itself can hold that pointer. Each session has a `metadata` field, spelled `Metadata` in C# and Go, where the developer stores file references such as an S3 path or a commit SHA.

Storing the reference doesn't deliver anything, because Anthropic mounts neither files nor GitHub repositories into self-hosted sandboxes. The studio's spawn script or `--on-work` handler retrieves the session through `GET /v1/sessions/{session_id}`, reads the field, and stages the level files into the working directory before any tool runs.